`values.yaml` and the name `mcp-tunnel` are the defaults that Helm commands use in Claude Enterprise MCP tunnel maintenance, unless a step says otherwise. The matching default for Docker Compose is location: its commands run in the install's deployment directory. When an install has another install name, put that name wherever `mcp-tunnel` appears in its steps and commands.